**Cloud metadata server access in an agent sandbox**

Cloud metadata server access is one of two things that a Linked billing agent sandbox must not have; the other is a mounted identity token. Withholding both keeps code in the sandbox from obtaining a JWT that matches your app's client authentication or one of your federation rules. Holding a JWT of that kind, the code could authenticate as your app or as one of your service accounts. Linked billing is part of Claude Platform OAuth, which is a Beta Service.